**Questions and Answers: Setting Up the claude-for-legal law-student Plugin**

*What does the cold-start-interview skill ask a student for?*

This skill, in the law-student plugin of Anthropic's claude-for-legal GitHub repository, is both an about-you interview and a materials intake. The interview side covers classes, bar jurisdiction and whether the student prefers a drill-me or an explain-to-me style. On the intake side it gathers past outlines, graded essays, old exams, MBE sets, syllabi and papers.

*Why might it warn that it cannot read my Downloads folder?*

The warning comes from the install scope check, which runs before the orientation. If the working directory is inside a project and is not the home directory, the skill says once that the plugin may be project-scoped, which would limit it to files in the current directory. Reading documents from places such as Downloads, Documents or Dropbox calls for a user-scoped install.

*What are the options at that point?*

The skill asks for a decision before going on. A student can keep project scope and move files into the folder, or pause and reinstall user-scoped following QUICKSTART.md. Students working from the home directory see no warning, because the check is skipped silently there.

*Which questions will it not repeat if another legal plugin already asked them?*

Once the shared company profile exists, the skill does not re-ask practice setting, company name, industry, what-you-sell, size, jurisdictions, regulators, risk appetite or escalation names. Questions particular to one plugin, among them playbook positions, review framework, house style and supervision model, remain with that plugin.